**Dividing safely when the divisor may be zero**

One safe-division pattern appears for three dialect groups, PostgreSQL/Redshift, Databricks/Spark SQL and MySQL:

```
a / NULLIF(b, 0)
```

Databricks also offers `TRY_DIVIDE(a, b)`, and MySQL can spell the check out by hand as `IF(b = 0, NULL, a / b)`. BigQuery has a dedicated function, `SAFE_DIVIDE(a, b)`, giving NULL rather than an error. Snowflake has two: `DIV0(a, b)` gives 0, and `DIV0NULL(a, b)` is said to give NULL. All of these descriptions are those of `references/sql-dialects.md` in the data-context-extractor skill, which ships in the data plugin of Anthropic's knowledge-work-plugins repository.